Before recommending any assistant to the partners at his accounting practice, Wen likes to know what is running underneath it. He had heard that Anthropic's proactive work app gained new features and asked what kind of models drive them.

The app is Claude Duet, which first appeared as a research preview and has had capabilities added since. According to Anthropic, those latest capabilities are powered by its best models for knowledge work. The phrase comes from Anthropic's description of the Dec 17, 2026 webinar "Meet Claude Duet: Your Proactive Agent for Work," which promised attendees a look at "the latest capabilities we've added since the research preview, powered by our best models for knowledge work." In his note to the partners, Wen can quote that line and attribute it to Anthropic.